A financial report, a corporate presentation, a professional consulting deck or trust-building content: these are the four uses for which one theme in Anthropic's theme-factory skill says it is best suited. That theme is Ocean Depths, a maritime design with a Deep Navy primary background, Teal and Seafoam accents and DejaVu Sans fonts. The list of recommended uses comes from the theme's own file in the anthropics/skills GitHub repository.